**The `ask` branch of a simple loop misses closed calls**

The `ask` branch below, from a basic Python SDK loop for Claude Managed Agents (beta), acts on `evaluated_permission` and the reviewer's answer alone. `approved_by_user` and `call_tool` are your own functions.

```python
approved = approved_by_user(event.name, event.input)
client.beta.sessions.events.send(
    session.id,
    events=[{"type": "user.tool_confirmation", "tool_use_id": event.id, "result": "allow" if approved else "deny"}],
)
if approved:
    client.beta.sessions.events.send(
        session.id,
        events=[{"type": "user.custom_tool_result", "custom_tool_use_id": event.id,
                 "content": [{"type": "text", "text": call_tool(event.name, event.input)}]}],
    )
```

A custom tool call can close while the person is deciding, for instance after an interrupt or a denial from another client. This code never detects the closure, so an approval still executes the tool.